How many branches does a response router need? A developer writing the backend for a fitness-coaching app wants one function that decides what happens after each Claude call, and needs the complete list of ways a reply can end.

The Claude Messages API reports this in `stop_reason`, which has nine values: `end_turn`, `max_tokens`, `stop_sequence`, `tool_use`, `pause_turn`, `refusal`, `model_context_window_exceeded`, `server_timeout` (in beta), and `schema_enforcement_failed`.

The field sits at the top level of the response object, not inside a content block, alongside `stop_sequence` and `stop_details`. A workout suggestion that finished normally looks like this:

```json
{
  "id": "msg_01234",
  "type": "message",
  "role": "assistant",
  "content": [
    {"type": "text", "text": "Start with a five-minute warm-up..."}
  ],
  "stop_reason": "end_turn",
  "stop_sequence": null,
  "stop_details": null,
  "usage": {"input_tokens": 100, "output_tokens": 50}
}
```

The router reads that top-level value and picks the branch.